Fatima is building a small dashboard that shows which helper agents Claude Code has launched during her workday. Claude sometimes starts several of the same kind, so she needs to know both what kind each one is and which individual one it is.

Claude Code's `SubagentStart` hook supplies both values. In addition to the common input fields, such as `session_id` and `cwd`, it receives `agent_id`, the unique identifier for the subagent, and `agent_type`, the agent name that the hook's matcher filters on. A command hook reads this JSON from stdin:

```json
{
  "session_id": "abc123",
  "transcript_path": "/Users/.../.claude/projects/.../00893aaf-19fa-41d2-8238-13269b9b3ca0.jsonl",
  "cwd": "/Users/...",
  "hook_event_name": "SubagentStart",
  "agent_id": "agent-abc123",
  "agent_type": "Explore"
}
```

She keys each dashboard row on `agent_id` and groups rows by `agent_type`. The hook also runs when Claude resumes a subagent, so she should expect repeat events for a row that already exists.